A project chat in Claude Desktop on third-party (3P) can be unusable for reasons other than the key that enables it. If the chat refuses messages, Projects may be hidden, which results from `projectsEnabled` being `false`. If projects lack a project chat entirely, the cause can be a tool name an administrator added to turn off Claude's search and list of tasks: project chats disappear wherever `disabledBuiltinTools` includes `mcp__session_info__read_transcript`.